Haruto is a site reliability engineer building a Claude Code plugin. Some of his AI helpers coordinate an entire rollout, while others know one tool deeply, and he wants the folder layout to show that difference.

He can borrow the layout of enterprise-devops, the sample plugin in the advanced example of the plugin-structure skill, which belongs to the plugin-dev plugin in Anthropic's anthropics/claude-plugins-official repository. Its agents are Markdown files grouped by role. The coordinators go in `agents/orchestration/`, which holds deployment-orchestrator.md and rollback-manager.md. The single-subject experts go in `agents/specialized/`, which holds kubernetes-expert.md, terraform-expert.md and security-auditor.md.

Both folders are listed in the plugin's manifest, `plugin.json`:

```json
"agents": [
  "./agents/orchestration",
  "./agents/specialized"
]
```

Haruto would put his rollout coordinator in the first folder and his tool experts in the second.